**HIPAA compliance** is the name of the Claude Console card used to enable HIPAA readiness for a Claude API organization under Anthropic's standard Business Associate Agreement (BAA). It appears on the Data privacy page, `platform.claude.com/data-controls/privacy`, and is shown to organization admins with the HIPAA management permission. Someone in an eligible organization who can't open that page, or can't find the option on it, should ask an organization admin to do the steps. The enablement is permanent, and an administrator can't disable it later.